The comps-analysis skill in anthropics/financial-services suggests number and layout conventions for the comparable company spreadsheets Claude produces. Percentages and margins take one decimal (12.3%), and valuation multiples also take one decimal (13.5x). Dollar amounts have no decimals and use a thousands separator (69,632). The layout has no borders, all metrics are center-aligned, column widths are uniform and row heights are consistent. If the user provides a template file or specifies different formatting, that is used instead.